**Q: I set `user.email` through `OTEL_RESOURCE_ATTRIBUTES`, but since our developers started logging in through the Claude apps gateway, Claude Code exports something else. Why is my value gone?**

The gateway identity overrides it. In sessions signed in to a Claude apps gateway through `/login`, the Claude Code CLI stamps OpenTelemetry exports with the authenticated identity and applies it last. Any `user.*` and `identity.*` keys set through `OTEL_RESOURCE_ATTRIBUTES` are ignored on those sessions.

What you receive instead comes from the sign-in and the identity provider (IdP): `user.id` is the IdP subject, `user.email` is the signed-in email, and `user.groups` is the IdP group membership as a comma-separated string. Each export also carries `identity.source: gateway-oidc`.